**Decision guide: which Snapchat Ads – Automations.app skill fits a data question**

The Claude marketplace on claude.com lists a plugin called Snapchat Ads – Automations.app. Its listing counts 12 skills for Snapchat Ads and names their areas as campaign planning, vertical creative, targeting, pacing, Snap Pixel and Conversions API QA (quality assurance), reporting, testing, and optimization. This guide sorts three of those skills by the question that an advertiser brings.

**Is the task to request reporting data?** Choose `snapchat-ads-api-report-plan`. It drafts reporting requests for the Snapchat Marketing API, and it checks four details: stats grain, windows, pagination and spend units.

**Is the advertised product an app?** Choose `snapchat-ads-app-measurement`. Working from aggregate reports, it reviews Snapchat Ads app acquisition, the install-to-event funnel and the app attribution setup.

**Does the question concern a product feed or individual products?** Choose `snapchat-ads-commerce-catalog`. Its review covers the health of the Snapchat Ads commerce feed, concepts for Collection Ads and results at the product level.

A short way to tell them apart is by what each skill works on:

- A reporting request, with its grain, windows, pagination and spend units, goes to `snapchat-ads-api-report-plan`.
- Aggregate reports about app acquisition, the funnel from install to event, or attribution setup go to `snapchat-ads-app-measurement`.
- A commerce feed, a Collection Ads idea or product-level results go to `snapchat-ads-commerce-catalog`.